**Our config maps friendly names to model strings for the Claude API. Do I need a second mapping table for the Anthropic managed offering on Google Cloud?**

You can keep one table, because Claude Models on Google Cloud (Anthropic managed) uses the same model IDs as the Claude API. Entries it offers include:

| Model | ID |
| --- | --- |
| Claude Fable 5.2 | `claude-fable-5-2` |
| Claude Opus 5.6 | `claude-opus-5-6` |
| Claude Sonnet 5.6 | `claude-sonnet-5-6` |
| Claude Haiku 5.5 | `claude-haiku-5-5` |

Earlier versions are there too: `claude-fable-5-1`, `claude-fable-5`, `claude-opus-5-5`, `claude-opus-5`, `claude-opus-4-8`, `claude-opus-4-7`, `claude-opus-4-6`, `claude-sonnet-5-5`, `claude-sonnet-5` and `claude-sonnet-4-6`. A correct ID still returns a 404 `not_found_error` when your Anthropic organization lacks access to that model.